Reviewing a colleague's draft, biostatistician Wen finds a long passage on how dropouts will be analyzed, placed in the chapter about people leaving the trial. The same chapter never says whether those people can be swapped for new recruits. The NIH/FDA clinical trial protocol template in Anthropic's anthropics/healthcare repository divides these topics. Section 7.2, Participant Discontinuation/Withdrawal from the Study, says it is important to capture the reason for withdrawal or discontinuation, because this may affect whether a participant's data are included in the analysis of results. It should also discuss replacement of participants who withdraw or discontinue early, if replacement is allowed. How those participants are handled in the analysis of study data should not appear in 7.2; the template directs that to Section 9, Statistical Analyses. Wen moves the passage to Section 9.